If `ant apply` refuses a Markdown file in `vaults/`, check whether there is prose beneath the frontmatter. In other Claude API resource files that prose has a destination: a deployment uses it as the message that opens every session, an agent takes it as `system`, and both memory stores and environments take it as `description`. That destination is the kind's text field, and a vault doesn't have one. The `ant` CLI needs version 1.30.0 or later for `ant apply`, and 1.34.0 or later for vault files.